A specifier, which a permission update calls `ruleContent`, does not belong on a Claude Code allow rule for an MCP tool. If you attach one hoping to allow only some of the tool's calls, the rule ends up matching no call at all. Write the allow rule as the plain name, as shown below for a tool on a server named `puppeteer`. When certain calls should be blocked, use matching on an input parameter instead.

```json
{
  "permissions": {
    "allow": ["mcp__puppeteer__puppeteer_navigate"]
  }
}
```